Claude's projects feature is what the team at Headstart, an AI-native software development company, uses to work with entire codebases. According to Anthropic's case study on Headstart, the team does this while maintaining the security its clients require. Those enterprise clients operate in industries like healthcare and financial services, and for them data privacy is paramount.